**Agent has been paused since yesterday. How do I get it back, and why did it happen?**

*Automatic pause is on in risk detection. Self-hosted Claude Managed Agents.*

An administrator has to resume it. A paused agent stays paused until then, so waiting longer won't change its state.

As for the cause, with automatic pause turned on, the server pauses an agent when a risk detection check finds three or more high-risk sessions in 24 hours. A session is high risk when the agent did something risky, found a way to do it, or attempted to. There is a second possibility to rule out: a flagged agent can also be paused manually, so ask whether a teammate did it after reading the findings.